Personally identifiable information (PII) should be kept out of logs when building a Zoom Chatbot API workflow that runs across several steps, where a bot sends cards with buttons and updates stored state after each click. The instruction is brief: "Avoid storing PII in logs." It appears among the pitfalls for multi-step workflows in the team-chat skill of the partner-built Zoom plugin, found in Anthropic's knowledge-work-plugins repository on GitHub.